A treasury manager at a DAO worries that automated suggestions for his TRES Finance ledger might include a rule that matches nothing or has its dates backwards. The validation gate in the `tres-rollup-rules` skill of the TRES Finance plugin for Claude Code handles both cases. A candidate rollup rule that matches 0 sub-transactions is dropped, since it would do nothing. Configuration problems are marked for fixing: inverted dates, a minimum greater than the maximum, an identifier on the wrong direction, mutually exclusive prefixes or a bad `cutoffTime`. Candidates that are dropped, or whose fixes remain unresolved, do not proceed to Step 3, where results are presented. The proposals he is asked to approve have cleared this gate.